Paying for Claude by invoice with net terms, starting with a trial or finding the plan on AWS Marketplace is not possible on Team or on self-serve Enterprise. Those two plans likewise come without consultation, tiered incentives on committed spend and customer success support, which is tied to certain spend thresholds. All of these options belong to a single plan, Claude Enterprise (sales-assisted).